A user turn, the result of a tool, and an update on status all travel between an application and its agent as messages. Claude Managed Agents, Anthropic's beta feature for autonomous agents, groups these messages under a single term: events. The word covers the whole exchange between the two sides, so it is broader than the user's input alone.